**How to check the checker during a migration with the Claude Code Migration Kit**

A migration relies on tools that judge the port, and those tools can be wrong. The test runs of the Claude Code Migration Kit supply three practices.

1. **Distrust a dependency map with no edges.** In Run 1 (toml 0.10.2, Python to TypeScript), aiming the depmap script's `--root` at the package directory instead of the repo root yielded 0 edges with no complaint. The wrong map passed for a clean one. After that run the script was changed to warn when several files produce zero edges.

2. **Debug the referee before believing its verdicts.** A parity referee compares the port's behavior with the live original. Run 1's referee shipped 2 bugs before the port revealed any: its comparator tripped on whitespace differences, and JSON.stringify silently converted NaN and -Infinity to null. The lesson written into the kit's README is that 12/12 "diverge" usually means a broken referee, not a broken port. Run 1's final score was 12/12 scenarios byte-identical after JSON normalization. The matches covered error messages with line/column positions and one bug-for-bug check, where both implementations emit the same defective output for embedded control characters.

3. **When a test fails, verify its expectations first.** Run 2 (tinyexpr, C to Rust) had a single failing test, `test_syntax`, an error-position mismatch. The referee was examined before the port: the C binary confirmed all 14 expected error positions, which exonerated the translated test. The divergence was then traced to two bugs in the port. One was an identifier-start mismatch, in which the Rust code accepted `_` where C's `isalpha()` rejects it.

Checking first therefore pointed at the referee in Run 1 and at the port in Run 2.